`external_user_details.reference_id` holds the platform's own reference for the entity behind a Claude API user profile, for example the key of the end-user's row in the platform's database. The string can be 1 to 255 characters long. Anthropic does not interpret the value, and it does not enforce that the value is unique.

```json
{ "external_user_details": { "reference_id": "customer-48213" } }
```